A tool list that shifts from one request to the next leaves Claude Fable 5.1 and Claude Opus 5.5 thinking blocks unaffected, yet it is an edit for Claude Fable 5.2 thinking blocks. This model-specific rule applies to tools supplied through the MCP connector. Whichever preserved-thinking model is in use, two safeguards are advised: run a test of the integration, or fix the list in place by pinning the MCP server's tools where that option is supported.